A structural biology postdoc has twelve computer-designed miniproteins and wants to know which end of each chain points away from the target. Inspecting every model by eye is slow and gives no numbers she can compare.

Binder Gauntlet, a Claude Code skill in the GitHub repository anthropics/life-sciences for designing and checking de novo miniprotein binders, covers this in its developability checks. Its reference file, `binder-gauntlet/references/developability-checks.md`, tells Claude to compute two quantities for the termini. One is the relative SASA (solvent-accessible surface area) of the first 3 and last 3 residues, which shows how exposed each end is. The other is the minimum distance from those residues to any target atom in the complex model. With both values per terminus, she can see which end is exposed and far from the interface, and so a candidate for a tag or fusion.